**Claude Mythos 5 plus US-only inference: AWS, Google Cloud, or direct?**

Direct or Anthropic-managed Google Cloud, but not AWS. Claude Mythos 5, Mythos 5.1 and Mythos 5.2 share the same data residency coverage, meaning support for choosing where inference runs with `inference_geo`:

- On the first-party Claude API, they work through both the Messages API and Claude Managed Agents.
- On Claude Models on Google Cloud (Anthropic managed), they work through the Messages API. Workspace geo (where data is stored at rest) and the workspace's inference geo settings are not configurable on that platform.
- Claude Platform on AWS has no Mythos model among its data residency models, for either API.

If you need a geographically pinned managed agent on one of these three models, the Claude API is the platform that lists it.